**Q: My PI wants a write-up of the analysis I ran with Claude Science, in Word, and she always asks where each number came from. Do I have to assemble that by hand?**

No. Ask Claude in the chat for a report of your analysis, with the numbers footnoted to their sources, so that your PI can trace a value back to where it came from. You can ask for the report as a Word file. A request such as "Write a report of this analysis as a Word file, with numbers footnoted to their sources" covers both needs. Claude can make mistakes, so check the results yourself before you rely on them.